For months, Nadia's analytics team has exported a key in their shell profiles to run Claude Code. The morning after an admin rolled out login rules to their machines, Claude Code stops at startup for all of them.

The cause is `forceLoginMethod` or `forceLoginOrgUUID`. When either is set, Claude Code blocks at startup any session that authenticates with `ANTHROPIC_API_KEY`, `ANTHROPIC_AUTH_TOKEN`, or `apiKeyHelper`. Under `forceLoginOrgUUID`, Claude Code can't verify organization membership for such a credential, and it refuses the credential even when managed settings supply it. Under `forceLoginMethod`, the credential would stand in for the required sign-in.

Nadia's admin deployed `forceLoginOrgUUID` for a Claude Console organization, so the fix has two steps. The team removes those environment and helper credentials from each machine, and then each developer runs `/login` to create a saved API key.